**I'm writing a renderer against the Zoom Video SDK for Windows. My understanding is that a raw video frame only comes as one combined buffer, so I have to split out the planes myself. Is that true?**

No. The raw video frame interface, `YUVRawDataI420`, gives you each plane directly. According to the Windows API reference in the partner-built Zoom plugin (anthropics/knowledge-work-plugins), `GetYBuffer()`, `GetUBuffer()` and `GetVBuffer()` return the Y, U and V planes separately, and `GetAlphaBuffer()` returns an optional alpha channel. The combined form is also there: `GetBuffer()` returns the full YUV buffer and `GetBufferLen()` its length.

```cpp
virtual char* GetYBuffer() = 0;
virtual char* GetUBuffer() = 0;
virtual char* GetVBuffer() = 0;
virtual char* GetAlphaBuffer() = 0;      // Optional alpha channel
virtual char* GetBuffer() = 0;           // Full YUV buffer
virtual unsigned int GetBufferLen() = 0;
```